A sales operations lead asks her engineer for a script that manages the supervisor-and-agent groupings in the company's phone system. It should set up a new one, change it when the team is reorganized, and remove it when the team disbands. The engineer needs to know which permissions to request.

In Zoom Phone these are monitoring groups, which hold monitors and monitored members. The Zoom plugin's granular OAuth scopes reference, in anthropics/knowledge-work-plugins, lists a separate scope for each step:

- Create a monitoring group: `phone:write:monitoring_group:admin` or `phone:write:monitoring_group:master`
- Update a monitoring group: `phone:update:monitoring_group:admin` or `phone:update:monitoring_group:master`
- Delete a monitoring group: `phone:delete:monitoring_group:admin` or `phone:delete:monitoring_group:master`

The resource name `monitoring_group` stays the same and only the action changes. Creation uses `write` and editing uses `update`, so a script covering all three steps requests three scopes.